An unfamiliar parameter or model name in Claude API code may be a recent addition. To check, an agent or developer needs a record of what was added or changed, with dates attached, covering models, features, parameters and defaults alike. Claude Platform keeps that record in its Release Notes, available at `https://platform.claude.com/docs/en/release-notes/overview.md`.